**Who is responsible for what: a Go service and a Java service compared**

Authentication for Claude Models on Google Cloud (Anthropic managed) is shared among four parties. Knowing each one's job tells you where to look when a call fails. Go and Java are the two SDKs whose client behavior differs from the rest.

**Your code** chooses the credential source. A Go program can set `TokenSource` to an `oauth2.TokenSource` or rely on Application Default Credentials (ADC). Passing a Google credentials object isn't possible in Go. A Java program uses `GoogleCloudBackend.fromEnv()` to read ADC, and the same call picks up the project, location, workspace ID and base URL variables.

**The SDK client** sends the access token with the request. The Go client also holds on to a token from `TokenSource` until that token expires. The Java client doesn't do this for its token provider, `.bearerTokenSupplier()`: it asks on every request, and caching is your job.

**Google Cloud** controls access at its gateway, `claude.googleapis.com`. The gateway first checks the Google Cloud credentials. Next it checks whether the caller holds the IAM permission that this particular request needs, and it answers with HTTP 403 if the caller doesn't. Finally it forwards the request.

**Anthropic** receives the forwarded request and validates it.

Suppose both services run under the same service account and both receive a 403 from Google Cloud for a missing permission. The request never got as far as Anthropic's validation, and changing the SDK language won't help. Granting that service account an IAM role that includes the permission is the remedy.